A freelance developer named Tomás is writing a Zoom client library for a small accounting firm. He plans to hard-code one requests-per-second ceiling and apply it to every call, then forget about throttling.

The Zoom plugin's `build-zoom-rest-api-app` skill, in the anthropics/knowledge-work-plugins repository, warns against exactly this: "Rate limiting is nuanced (don’t assume a single global rule)". Its reason is that Zoom limits can vary by endpoint and may be enforced at the account, app or user level, so one fixed number may not match what a given call faces.

The skill recommends three habits instead. Tomás should treat quotas as potentially shared across the whole account. He should implement backoff, meaning the client waits before retrying a throttled call. He should also monitor the rate-limit headers in responses, for example `X-RateLimit-Remaining`. Further detail sits in the skill's `concepts/rate-limiting-strategy.md`.